Two weeks of rule-writing went by at a theme park operator before anyone asked whether Anthropic could even reach the service meant to approve staff requests to Claude. The quicker order is to prove the connection first.

Inference hooks, available only to Claude Enterprise organizations, reach a first round trip in three steps:

1. Run an AI security server, the service that gives verdicts, that reads each request and returns `{"action": "allow"}`.
2. Expose it at a public `https://` URL, for example behind a TLS-terminating reverse proxy on a host that the operator controls. A reverse-tunnel service will not do.
3. Have an administrator set that URL as the endpoint and run **Test connection**. The result reports the verdict that the server returned.

Such a server accepts every request, unsigned ones included. Add signature verification before enforcing.